`usage.output_tokens` and `usage.output_tokens_details.thinking_tokens`, the billed output count and its thinking share in a Claude API response, both exclude other model calls. Three kinds are left out: compaction summaries, advisor calls, and attempts made before a server-side fallback. Each of those is recorded as an entry in `usage.iterations`. Those entries do not report a thinking count of their own.